The phrase "organizations with restricted changes" stopped a developer at a ferry-ticketing company. He was about to automate which add-ons Claude loads in the booking team's Slack channel and couldn't tell whether the label covered his employer, whose Claude Enterprise organization stores its data outside the US.

It does. In Claude Tag, storing data outside the US places an organization in that group, and it is the group named in the warning that some organizations can't add plugins to a Claude Tag Bundle. A Bundle gives Claude tools in the Slack channels and workspaces that it's attached to, and it can load plugins into Claude's sessions.

He should therefore not count on adding plugins through the beta Claude Tag API, which is for Claude Enterprise organizations only. Removals need care too: an organization with restricted changes might be unable to add any removed plugin back.